**`sampling/createMessage` inside Multi Round-Trip Requests**

`sampling/createMessage` is the method of a sampling entry in `inputRequests` under the Multi Round-Trip Requests (MRTR) pattern of Model Context Protocol (MCP) 2026-07-28. Its params include `messages`, `modelPreferences`, `systemPrompt` and `maxTokens`.

```json
"capital_of_france": {
  "method": "sampling/createMessage",
  "params": {
    "messages": [
      {
        "role": "user",
        "content": {
          "type": "text",
          "text": "What is the capital of France?"
        }
      }
    ],
    "modelPreferences": {
      "hints": [{ "name": "claude-3-sonnet" }],
      "intelligencePriority": 0.8,
      "speedPriority": 0.5
    },
    "systemPrompt": "You are a helpful assistant.",
    "maxTokens": 100
  }
}
```

The client's matching `InputResponses` entry carries `role`, `content`, `model` and `stopReason`, for example `"endTurn"`.